**Finding and running a skill that an MCP server provides**

There are two ways to put an MCP server's skill to work in Claude Code: ask Claude, or enter the skill's name as a command. Both assume Claude Code v2.1.331 or newer, or v2.1.347 when the skill comes from a claude.ai connector. If you don't know the name yet, how you look depends on where you work. In the Desktop app's Code tab, type `/` at the prompt. Terminal and VS Code users can do the same or run `/skills`.